**Create the folder first, then write into it**

One Claude API response might carry a request for `mkdir reports` followed by a request for `cd reports`. Run out of order or in separate shells, the second could fail or have no lasting effect. The correct handling is sequential execution inside one session, followed by a single `user` message that contains every result. Multiple `tool_use` blocks in one response are known as parallel tool use, and this is how they are processed for the bash tool, `bash_20250124`.